Requests from a Claude Code session to github.com or any of its subdomains lose their `Authorization` header on the way through the self-hosted Agent Proxy, which is in public beta. A token that the session supplies in that header is therefore dropped. This is why the GitHub CLI, `gh`, gains no access from a `GH_TOKEN` environment variable set in the session, even when the variable holds a real token.